**Q: I didn't set any permission policy on my Managed Agents agent, and it ran `bash` without asking me. Bug?**

That is the default behavior. In Claude Managed Agents, a permission policy controls whether tool calls need approval, and the prebuilt agent toolset (`agent_toolset_20260401`, which includes `bash`) defaults to `always_allow`. Under that policy the tool executes automatically.

Custom tools, the ones your own application runs, default to `always_allow` too. For those, the call is sent to your application marked `allow`, and your code executes it. MCP toolsets are the exception, defaulting to `always_ask`. If you want approval before shell commands, set a policy explicitly with an entry in the toolset's `configs`:

```json
{ "name": "bash", "permission_policy": { "type": "always_ask" } }
```